Task budget sizing on the Claude API begins with a measurement: per-task token spend with no budget set. Take the 99th percentile of that distribution as the first value, then test higher and lower ones. Two limits apply at the low end. A budget under the documented floor is rejected, and a very tight one can produce refusal-like behavior. Task budgets, which the model sees and paces itself against, are a beta feature that only some current models offer.